**Workflow fan-outs and prompt caching in Claude Code**

A workflow fan-out of same-prefix agents, meaning agents whose requests begin with identical content, gets special scheduling in Claude Code. The first agent starts, and Claude Code holds all the others for up to 5 seconds by default. The purpose of the hold is to let their first requests read the prefix that the first agent wrote to the prompt cache.